**Checking a folder of images against written rules**

A marketing team may need its assets compared with brand guidelines, a product team may want UI screenshots reviewed against accessibility rules, and a design team may have a batch of exports to test against a style guide. All three jobs pair a written rules document with a folder of images. Claude Opus 5.5 handles this kind of task by keeping the document and the images together and checking one against the other throughout the folder.